`actor.user.uid`, `actor.user.email_addr`, `src_endpoint.ip` and `http_request.user_agent` are set only for a `user_actor` when an Anthropic Compliance API Security posture activity is mapped to the Open Cybersecurity Schema Framework (OCSF) 1.6.0. They come from `actor.user_id`, `actor.email_address`, `actor.ip_address` and `actor.user_agent` respectively. `actor.app_name` is set only for a `system_actor`, from `actor.service`; OCSF 1.9.0 deprecates that attribute in favor of `actor.application`. A `user_actor` sample:

```json
{
  "actor": {
    "user": {
      "uid": "user_01TuVwXyZaBcDeFgH2JkLmN4",
      "email_addr": "admin@example.com"
    }
  },
  "src_endpoint": { "ip": "192.0.2.34" },
  "http_request": { "user_agent": "ExampleBrowser/1.0" }
}
```